**Q: We gave a few RBAC Groups their own Claude Code managed settings, but plenty of people aren't in any of them. What do those members get?**

They receive the default Claude Code managed settings, provided the organization is in `rbac_groups` mode. In the beta Claude Code Managed Settings API, the default settings are the ones given to members who belong to no RBAC Group in `rbac_group_order`, the organization's ordered set of groups. The test is membership in a group that appears in that order, so a member whose groups are all outside `rbac_group_order` also gets the default. You can inspect it with:

```
GET /v1/organizations/claude_code/managed_settings/rbac_group_default
```